**My wrapper script starts Claude Code as a child process and then exits. Agent view now shows those sessions as failed and names my script. What's wrong?**

A launcher configured through `CLAUDE_CODE_PROCESS_WRAPPER` (Claude Code v2.1.208 or later, ignored on Windows) has to replace itself with Claude Code, not spawn it and leave. Forking a child and exiting orphans the Claude Code process, and the background service can't track it. Agent view marks that session failed with a message naming the launcher, and the service reaps whatever the launcher left behind.

Claude Code passes its full command as the script's arguments, so make `exec "$@"` the last line:

```bash
#!/bin/sh
# Your organization's setup goes here.
exec "$@"
```